**Troubleshooting: a linked billing customer's requests are refused over payment**

*Applies to:* platforms using Anthropic's linked billing (beta), where a customer links its Claude Console organization and Anthropic bills it directly for customer-paid requests.

**Symptom.** Customer-paid requests are refused, although the customer says its account holds credit or that it has just added funds.

**Check what kind of credit the account holds.** Linked usage is charged to the customer's prepaid balance or its invoice, and some promotional credits can't be applied to it. Four sources can pay:

- credit the customer bought (the prepaid balance)
- the invoice, for a customer billed monthly
- billing corrections from Anthropic
- credits written into the customer's agreement

When nothing on the account is able to pay, requests may be refused. Anthropic may revise this list as its credit programs change.

**Allow time after a purchase.** Funds that the customer adds can take some time to apply, so refusals may continue for a while after the purchase.

**Read the status code.** A 402 means the customer has reached its spend limit or can't currently be billed, for example because it is out of credits or suspended. The customer has to act, so ask it to check limits and billing in the Claude Console. The platform isn't billed for the refused request. It can pause the feature, or resend the request as platform-paid and tell the customer how long it will cover usage.

**Don't use analytics data to confirm recovery.** Data in the Usage and Cost Analytics API (beta) typically refreshes within four hours and can take up to 24 hours. Recent traffic missing from that API does not show that requests are still failing.